Converting prospects at scale calls for outreach that reads as genuine and relevant, and personalizing that outreach without losing quality has been hard for sales software to achieve. Thousands of sales teams, from startups to enterprises, address the problem with a platform that joins AI-powered personalization to end-to-end sales engagement. That platform is Apollo, and Anthropic's customer story on the company reports that its AI messaging runs on Claude.